When someone changes teams, you can take them out of a directly created Claude Enterprise group without ending their organization membership. The operation needs an Enterprise Admin API key with `write:rbac_groups`. Its confirmation echoes the `rbac_group_id` and `user_id` and is marked `type: "rbac_group_member_deleted"`. Both IDs go in the path of the Admin API request, `DELETE /v1/organizations/rbac_groups/{rbac_group_id}/members/{user_id}`.